**We use Claude Platform on AWS. Do batch jobs still go to api.anthropic.com?**

They go to an AWS hostname instead. To create a Message Batch, which is a set of Messages API requests processed together, on Claude Platform on AWS, send a POST request to:

```
https://aws-external-anthropic.$AWS_REGION.api.aws/v1/messages/batches
```

Replace `$AWS_REGION` with your AWS region, or set it as a shell variable. The path, `/v1/messages/batches`, matches the one on the Claude API at `api.anthropic.com`, and only the host differs in the URL. Authentication changes as well: the AWS example signs the request with AWS SigV4 using AWS credentials and names the workspace in an `anthropic-workspace-id` header.